**Who can confirm zero data retention eligibility on a cloud provider**

An organization that reaches Claude through a cloud provider should not assume that zero data retention carries over to Claude Opus 5.6. The question goes to the account team, and without confirmation from Anthropic, 30-day retention is the setting to use for that model. On one provider there is another party able to give the confirmation: AWS, for organizations that use Claude Opus 5.6 on Amazon Bedrock.